Ten cases are the minimum for a commerce agent's first eval set, and two more come after those pass, making twelve per role in the commerce-builder command `/author-commerce-evals`. All use real catalog or listing ids and are authored together with the user. The merchant extras test that the target named on turn one is what gets staged on turn three, and that a change across several listings stays within the item cap with a single round of reads. The shopping extras test a turn-one constraint that persists or is superseded by turn three, and a budgeted plan whose total is computed with any miss stated.